**Q: When would I reach for self-hosted-llm-serving?**

Use it when your startup is deciding whether to serve an open-weight or fine-tuned LLM online. The skill belongs to the AWS Startups Solution Architecture plugin, and the plugin's Claude marketplace listing attaches two financial conditions to the startup it has in mind. The company pays for every GPU replica from a fixed cost ceiling, and it cannot commit to capacity for years. The listing frames the situation as a decision about whether to serve the model online. Recurring offline jobs are covered by the plugin's self-hosted-llm-batch-inference skill instead.